**Q: Frontend dev here. How should I lay out an answer where Claude used web search? I was going to join all the text together and drop the rest.**

Dropping the rest loses the transparency. In the Claude API, the block types returned by the built-in web search tool (type `web_search_20250305`) are designed for specific UI rendering:

- Render text blocks as regular content.
- Display the web search results as a list of sources at the top.
- Show citations inline with the text, with the source domain, page title, URL and quoted text.

With this layout, users can follow how Claude arrived at its answer and see which sources supported it. Your organization must enable the Web Search tool at https://platform.claude.com/settings/capabilities before use.